**Q: 200K tokens sounds enormous. How quickly could a research agent realistically burn through that?**

Very quickly, if it reads large files. The Claude Cookbook (March 20, 2026) recorded a baseline research-agent run with no context management, then clipped its token trajectory at 200K to show how it would look on a 200K-token window. No new run was made for this. The agent completed only 3 turns before reaching the point where the Claude API would reject the next request. Its last successful context measured 168,242 tokens. At the cutoff, it had attempted 8 file reads and taken 2 notes, so the research task was left unfinished. Those figures come from one example run, not a general benchmark.